**We're writing a cleanup job that strips role grants from any identity our team didn't create. Is there anything to exclude in projects that use Claude Models on Google Cloud (Anthropic managed)?**

Yes, exclude the service agent that belongs to `claude.googleapis.com`, the service that serves the API for Claude Models on Google Cloud (Anthropic managed). Enabling `claude.googleapis.com` on a Google Cloud project creates this service agent for the project, so nobody on your team created it by hand and your job could match it. Leave its role grants in place. If they're removed, Claude Models on Google Cloud (Anthropic managed) stops working in that project.